**Q: I'm refining a skill with Claude in chat and it has several files. Is there a better way than describing each change in a message and hoping Claude finds the right spot?**

Yes. While you iterate on a custom skill with Claude in chat, the skill files open beside the conversation, and you can request edits directly in them. Highlight the text you want changed, click "Edit with Claude," and type what you want done.

A multi-file skill doesn't need one round per edit. You can leave edit requests across the different files, for instance one in skill.md and another in a REFERENCE.md, and then send them together. Claude applies all of them in one pass.